Comparing vendor quotes, a procurement specialist at a publishing group wants to know what comes bundled in the per-seat plan for her company's staff, so she can avoid paying twice for the same thing.

Anthropic lists the contents of the Claude Enterprise plan as Enterprise security and compliance, chat, Claude Code, Cowork, connectors, SSO, directory sync (SCIM) and audit logs, among other features. For employees, that means chat, Cowork, Claude Code (the tool for building, debugging and shipping software in natural language) and connectors, which give Claude context from tools such as Gmail, Google Drive and Slack. For administrators, it means SSO, or single sign-on, along with directory sync and audit logs. She can tick each of these items off as part of the Enterprise plan.